# Timeline: One Organization-Owned Plugin in a Publishing Pipeline

This example follows a pipeline that publishes a Plugin through the Claude platform's beta organization Plugins API. The labels A, B and C stand for successive uploads.

**First upload.** The pipeline sends the files of version A to `POST /v1/organizations/plugins`. That single Create Plugin request makes the organization-owned Plugin and its first version.

**Second upload.** Version B goes to `POST /v1/organizations/plugins/{plugin_id}/versions`, the Create Plugin Version endpoint. Nothing has been pinned yet, so B becomes the version served to members.

**Review.** `GET /v1/organizations/plugins/{plugin_id}/versions` now shows B ahead of A, since the newest version comes first. Either can be fetched by ID from `GET /v1/organizations/plugins/{plugin_id}/versions/{version}`, which can also return the Plugin's newest version.

**Rollback.** The team prefers A and selects it with Update Plugin, `POST /v1/organizations/plugins/{plugin_id}`. Members are served A again, and the served version is now pinned. Pinning cannot currently be undone, through the API or in claude.ai.

**Third upload.** Version C is uploaded with Create Plugin Version and stored. Because of the pin, members continue to be served A, even though C is the newest version.

**Cleanup.** The pipeline later comes across a Plugin that it never created. It does not call `DELETE /v1/organizations/plugins/{plugin_id}` for that reason alone. The Delete Plugin documentation says not to, as an administrator or a member might have added the Plugin in claude.ai.